Kenji maintains the website of a family-run garden center. His pages read well, but he doesn't know how to prepare them for people arriving through search.

The draft-content skill, found in the marketing plugin of Anthropic's anthropics/knowledge-work-plugins repository, has SEO (search engine optimization) instructions that apply to blog posts, landing pages and other web-facing content. Claude is told to suggest a primary keyword based on the topic and to recommend four places for it: the headline, the first paragraph, the subheadings and the meta description.

The skill also tells Claude to suggest internal and external linking opportunities, to recommend a meta description under 160 characters, and to note opportunities for image alt text. When Kenji requests a blog post on spring planting, the SEO recommendations are included after the draft.